`anthropic-version` is an optional header, of type string, that the Claude API's List RBAC Group Members endpoint accepts. The example request in the API reference sets it to `2026-10-21`:

```bash
curl https://api.anthropic.com/v1/organizations/rbac_groups/$RBAC_GROUP_ID/members \
    -H 'anthropic-version: 2026-10-21' \
    -H "Authorization: Bearer $ANTHROPIC_API_KEY"
```

List RBAC Group Members returns the members of an RBAC Group and is part of the RBAC Groups API, which is offered to Claude Enterprise organizations only.